**Decision guide: a self-hosted Claude Code session or runner won't start, stop or report healthy**

Claude Code 2.1.341 and 2.1.345 changed several behaviors of the self-hosted runner. Match the symptom to the change.

**Does the runner or a session fail to start, and is `--hooks-dir` in use?** Check that folder. Since 2.1.345, a hooks folder that hangs or errors for 60 seconds can stop either one from starting.

**Is a `git` wrapper installed?** From 2.1.341 it has to let through new session-start commands, among them `symbolic-ref`, `for-each-ref`, `version` and fetches into `refs/worktree/`.

**Does the session have a very long tool list?** A wrapper script has to forward `--session-args-file`, `--sdk-url` and `CLAUDE_CONFIG_DIR`, and launch 2.1.341 or newer.

**Is another sandboxed session unable to edit `--base-dir`?** On macOS and Linux, 2.1.345 requires that session to start in the folder or to allow it in user or managed settings.

**Is `/healthz` silent on an on-demand runner?** The runner may still be trying to register, and the page gives no answer during that time. Allow a liveness probe two minutes or more. Version 2.1.341 had also added `--health-host 127.0.0.1` and a `/readyz` page on the orchestrator.

**Is a session slow to release under `--push-outcome-on-release`?** Since 2.1.345 a slow push can keep its session for up to 15 minutes. A runner should have at least 110 seconds to stop.

**Is a queued session being kept off runners that already failed it?** Claude Code on the web added an admin option for this case in 2.1.345, named "Retry on any runner".